Some lessons arrive with no standard code from either the lesson or the teacher. In that case the `k12-lesson-differentiation` skill has Claude search the Learning Commons Knowledge Graph by topic, supplying a list of words or phrases; one of them appearing in a standard's description is enough for a match. The closest match is chosen from the `standards` array, and its `code`, or that code's parent prefix, can drive a second search that retrieves related standards. The topic search is the keyword form of `find_standard_statement`:

```
find_standard_statement(keywords=["<word or phrase>", "<word or phrase>", …], academicSubject="<subject>")
```